Someone who splits their chats between two Claude accounts may see usage stats that reflect only part of their activity. Activity is not combined across accounts in Claude's monthly recap, the Reflect page offered on Free, Pro, Max and Ultra plans when memory is on. The recap for one account describes that account alone, and conversations from the second account are not part of it.